A recipe app's team moves its meal-planning job out of the organization's default Claude workspace and into a new one. The job signs in with short-lived tokens obtained from its CI identity. It worked before the move, and now it cannot act in the new workspace.

Workspace membership is the thing to check. In Claude Platform's Workload Identity Federation (WIF), a federated token acts as a service account, a non-human identity with an `svac_` ID. That service account must be a member of a workspace before federated tokens can act there. Every service account has an implicit membership in the organization's default workspace, so no membership step was needed earlier.

Other workspaces need an explicit membership. The developer adds one through the Admin API with `POST` on `/v1/organizations/service_accounts/{service_account_id}/workspaces`, using an `org:admin` token.